Veterinary technicians say the discharge-note tool "drags," and its developer has one stopwatch figure per request that explains nothing. For an application that calls the Claude API, four measures locate where a wait comes from:

- **Time to first token (TTFT):** from sending the request until the response starts, even with a thinking token.
- **Time to first visible output:** until the first text or the start of a tool call arrives.
- **Time to finish (TTLT):** until the response is complete.
- **Output speed (OTPS):** tokens per second between the first token and the last, thinking included.

Latency is judged per completed task, on the wait that the application's users actually feel. A technician who needs the whole note before handing a pet back feels time to finish, so the developer starts from that measure and uses the other three to see which part is long.